Marking a user profile as eligible for Enterprise Frontier Safeguards (EFS) is a statement from the platform to Anthropic, and it carries two claims. The first is that the platform established the customer's eligibility in the way the EFS terms require. The second is that the platform holds the required records. Those records might be audited by Anthropic.